The @-mention of Claude is optional in a direct message (DM) with Claude Tag. A user can send follow-up requests in the same DM without it, such as asking for a Monday list of deadlines and threads at risk, having Claude block time on the calendar, or requesting a Friday recap to forward.